The head of a small biotech's lead program wants his own drug to appear in a comparison table beside its rivals, backed by evidence of the same quality. The Research phase of the asset-comps skill, published in the anthropics/life-sciences repository, calls that drug the subject asset and tells Claude to research it at Level 1 depth, the exhaustive tier, for its row in the main table.

Four kinds of information are required. Efficacy needs specific numbers for each reported trial, with the population, line of therapy and comparator. Safety needs incidence rates. Dosing and route means dose, frequency and route of administration, as approved or as used in the latest trial. Finally, Claude records the drug's stage in the indication and region and the next stated milestone, each with its source.